Key metadata in a legal document includes the parties involved, dates, contract terms, and specific clauses. Claude can extract this metadata automatically and sort it into categories. Once organized that way, a large document set becomes easier to search, analyze, and manage. Contract management, compliance checks, and the creation of searchable databases of legal information are uses where this extraction is especially helpful.